A contractor maintaining a car-wash chain's membership chatbot heard from a colleague that one command could help with slow replies from the Claude API. She remembers the words "latency optimize" but not where they go. She has looked for a request parameter with that name and tried typing it as a message to her own chatbot.

The command is `/claude-api latency-optimize`. It belongs to the Claude API skill, and the place to run it is Claude Code:

```
/claude-api latency-optimize
```

Latency is the time a model takes to process a prompt and generate an output. Run in Claude Code, the command measures where her application waits for the Claude API and tests changes that shorten the wait without lowering output quality. One ordering rule applies to latency work: get the prompt working well first, because optimizing prematurely might hide what top performance looks like.